**Q: I want to redo the transcripts of recordings that Zoom manages, using my own settings. Does the `scribe` skill in the Zoom plugin for Claude pull the recordings too?**

It hands that step to another skill. For re-processing Zoom-managed recordings with your own transcript settings, the partner-built Zoom plugin for Claude chains two skills. First, `zoom-rest-api` fetches or downloads the recordings. Then `scribe` transcribes the exported media. The `scribe` skill calls this scenario "Zoom Recording Export + Re-Transcription" and says to use it when you must re-process Zoom-managed recordings with your own transcript settings. So retrieval belongs to `zoom-rest-api`, and `scribe` begins its work on the media once it has been exported.